After building an eval, a team lowering its Claude API bill picks between testing candidates it already has and letting a search find them. In the first case, the levers shortlisted by `/claude-api cost-optimize` are measured against the eval. In the second, the team supplies the goal "Cut cost per request" to `/claude-api hillclimb`, which runs its own search. Both options depend on the eval existing.